In Anthropic's knowledge-work-plugins repository, the cowork-plugin-customizer skill's search-strategies reference suggests two queries for identifying an organization's source control tool during plugin customization. One names products and the other names the units of code review:

```
"GitHub" OR "GitLab" OR "Bitbucket"
"pull request" OR "merge request"
```

The reference also lists what to look for: repository links and CI/CD mentions.